**Each support ticket my Claude agent handles is tiny. Why would a batch of 20 or 30 strain the context?**

The tickets are small individually, but their tool results pile up in one conversation. The customer service example in the Claude Cookbook's November 24, 2025 compaction recipe describes this case. Every ticket needs classification, research, prioritization, routing and a drafted response. When the agent processes 20-30 tickets in sequence, the history fills with the results of every classification, every knowledge base search and every drafted response, and token usage grows linearly. The recipe handles this in the Anthropic Python SDK with the `compaction_control` parameter, which clears the history and resumes from a summary when token usage exceeds a configurable threshold.